A smoke test is the last item on the checklist for a vineyard's tasting-note drafter: one Python script, run in an Azure Kubernetes Service (AKS) pod on Entra Workload Identity, that gets a reply from Claude. The Anthropic Python SDK does this through Workload Identity Federation, using `WorkloadIdentityCredentials` from the `anthropic` package.

```python
import os
from pathlib import Path
import anthropic
import requests
from anthropic import WorkloadIdentityCredentials

def fetch_entra_token_via_federation() -> str:
    response = requests.post(
        f"https://login.microsoftonline.com/{os.environ['AZURE_TENANT_ID']}/oauth2/v2.0/token",
        data={
            "client_id": os.environ["AZURE_CLIENT_ID"],
            "grant_type": "client_credentials",
            "scope": "api://<APP_ID>/.default",
            "client_assertion_type": "urn:ietf:params:oauth:client-assertion-type:jwt-bearer",
            "client_assertion": Path(os.environ["AZURE_FEDERATED_TOKEN_FILE"]).read_text(),
        },
        timeout=5,
    )
    response.raise_for_status()
    return response.json()["access_token"]

client = anthropic.Anthropic(
    credentials=WorkloadIdentityCredentials(
        identity_token_provider=fetch_entra_token_via_federation,
        federation_rule_id=os.environ["ANTHROPIC_FEDERATION_RULE_ID"],
        organization_id=os.environ["ANTHROPIC_ORGANIZATION_ID"],
        service_account_id=os.environ["ANTHROPIC_SERVICE_ACCOUNT_ID"],
        workspace_id=os.environ.get("ANTHROPIC_WORKSPACE_ID"),
    ),
)
message = client.messages.create(
    model="claude-opus-5-6",
    max_tokens=1024,
    messages=[{"role": "user", "content": "Hello from Azure"}],
)
```

The function returns a Microsoft Entra token, with `<APP_ID>` standing for the client ID of the Claude API audience app registration. The SDK exchanges that token for an Anthropic access token and handles refreshes. The rule, organization, service account and workspace IDs come from environment variables.